**Q: Flags for the commercial-legal setup interview?**

There are three. The cold-start-interview skill in the commercial-legal plugin of anthropics/claude-for-legal is invoked as `/commercial-legal:cold-start-interview`. Adding `--redo` re-runs it on a plugin that is already configured. With `--check-integrations` it only re-probes the integrations. The third flag, `--side`, takes `sales` or `purchasing` and re-runs only the playbook section of the interview for that one side.

```
/commercial-legal:cold-start-interview
/commercial-legal:cold-start-interview --redo
/commercial-legal:cold-start-interview --check-integrations
/commercial-legal:cold-start-interview --side purchasing
```